**The Blocked tool permission**

**Blocked** is a permission that a Claude user can set on an individual tool of a connector. It's the recommended setting for tools that aren't needed, as a precaution with custom connectors, which are remote MCP servers added by URL. To apply it, open your connectors at claude.ai/customize/connectors/yours, select the connector, and set that tool's permission to **Blocked**.